Eventbrite, a consumer platform, and Rippling, a maker of business software, are named together in an Anthropic case study as examples of companies whose customer support runs on the same vendor's Claude-powered agents. The pairing shows support that spans consumer-facing (B2C) and business-facing (B2B) companies across multiple industries. The vendor behind it is Decagon, a software platform for customer support.